# Worked Example: A Meeting Backend Using the Zoom RTMS SDK

Suppose a developer wants a server that prints the live transcript of Zoom meetings through Realtime Media Streams (RTMS). This example uses settings from the `zoom-rtms` skill in the partner-built Zoom plugin (`anthropics/knowledge-work-plugins`).

In the Zoom General App, the developer first adds the four meeting scopes: `meeting:read:meeting_audio`, `meeting:read:meeting_video`, `meeting:read:meeting_transcript` and `meeting:read:meeting_chat`.

Next comes the environment:

```bash
ZM_RTMS_CLIENT=your_client_id
ZM_RTMS_SECRET=your_client_secret
ZM_RTMS_PATH=/webhook
ZM_RTMS_LOG_LEVEL=debug
ZM_RTMS_LOG_FORMAT=json
ZM_RTMS_LOG_ENABLED=true
```

The first two lines are required and hold the Zoom OAuth Client ID and Client Secret; the rest are optional. Because `ZM_RTMS_PORT` is unset, the webhook server uses its default port, 8080, while the path moves from the default `/` to `/webhook`. The log level could equally be error, warn, info or trace, and progressive is the alternative to the json format.

The handler reflects how RTMS work is kicked off. The backend waits for a start webhook event and processes no stream before it arrives.

```javascript
import rtms from "@zoom/rtms";

const RTMS_EVENTS = ["meeting.rtms_started", "webinar.rtms_started", "session.rtms_started"];

rtms.onWebhookEvent(({ event, payload }) => {
  if (!RTMS_EVENTS.includes(event)) return;

  const client = new rtms.Client();

  client.onTranscriptData((data, timestamp, metadata) => {
    const text = data.toString('utf8');
    console.log(`${metadata.userName}: ${text}`);
  });

  client.join(payload);
});
```

Any event outside the list returns early. A start event creates the client, registers the transcript callback and joins with the webhook payload.